`Mail.ReadWrite` is the permission behind three groups of write tools in Claude's Microsoft 365 connector for work or school accounts. The draft tools are `outlook_create_draft`, `outlook_create_reply_draft`, `outlook_create_reply_all_draft`, `outlook_update_draft`, and `outlook_delete_draft`. The deletion tools are `outlook_trash_thread`, `outlook_untrash_thread`, and `outlook_batch_delete_messages`. The tools that add or remove categories on messages are `outlook_modify_labels`, `outlook_modify_thread_labels`, and `outlook_batch_modify_labels`. Trashing a thread, batch deleting messages, and deleting a draft each move items to Deleted Items, and `outlook_untrash_thread` restores a conversation from that folder.